A freelance developer has inherited a Ruby on Rails 8.2 booking app from a client. He doesn't know how the tables are laid out, one page loads slowly, and the app is deployed with Kamal.

The Rails Query plugin in the Claude marketplace, by Lewis Buckley, covers each of these needs through `rails query`. Schema and model introspection lets him inspect how the database and the app's models are structured. He can write queries in ActiveRecord or in plain SQL, whichever suits the question. EXPLAIN helps him examine the query behind the slow page, and pagination lets him step through a large result in pieces. Remote execution via Kamal means he can run queries remotely.

All of it is read-only, and the plugin is for apps on Rails 8.2 or later.